When the credentials can't be hidden, trust has to move from the session's events to a record that the client keeps. This applies to Claude Managed Agents (beta) clients whose scripts can use API keys, Claude API access tokens or self-hosted worker cloud credentials. The client saves what the user decided first and sends the decision second. Later it executes the tool only when the saved decision is an approval. The calls guarded this way are `ask` calls, which wait for approval, and the event that no longer suffices alone is `user.tool_confirmation`.